A person's role on a self-hosted Claude Managed Agents server determines which Files API files they can reach. Administrators reach every file. The `developer` and `user` roles are restricted: people who hold either one reach only their own uploads and the files of sessions that they can read. The server API key isn't a person's role, but it reaches every file as well. These rules apply to the Files API preview on self-hosted servers, which is off until the operator provides a file store.